**Advisor entries in a multiagent roster**

An advisor entry has been accepted in the multiagent roster of a Claude Managed Agents agent since August 7, 2026. It is marked by its type:

```json
{"type": "advisor"}
```

The entry's `model` names the model to consult, and the session's primary thread can turn to that model mid-turn for strategic guidance. One condition governs the choice: the advisor has to be at least as capable as the model that the agent itself uses.